**Switching to a smaller model and losing the close calls**

Omar's chart-checking pipeline lets Claude magnify regions of an image. He is considering a smaller model, reasoning that the magnified crops do the hard part anyway.

They do only some of it. A zoom tool, which crops a region from the full-resolution original and enlarges it, recovers the pixels; calling an almost-touching crossing still depends on the model's visual reasoning. The Claude Cookbook zoom-tool recipe showed this on a near-tie question about two lines roughly 8 pixels apart. The question was tuned for claude-fable-5, the strongest chart reader in the recipe's benchmark, which was correct in 40 of 40 runs with the tool. Smaller models missed much more often, and claude-sonnet-5 was correct only once in 10 attempts with the tool available.

If Omar's charts contain near-ties of this kind, those results point to claude-fable-5 together with the tool.